Version 0.300.0 of `@opentelemetry/exporter-trace-otlp-http` and later releases require a newer `@opentelemetry/api` than `@opentelemetry/sdk-trace-node` allows. In a TypeScript project that exports Anthropic SDK spans with both packages, importing the exporter fails with "Named export 'SeverityNumber' not found". A project that stays on `@opentelemetry/sdk-trace-node` resolves the conflict by installing an exporter release below 0.300:

```bash
npm install @opentelemetry/exporter-trace-otlp-http@"<0.300"
```